**How much eval data a first agent needs**

One real case to build against and 2–4 more held in reserve is plenty, and a first version should not wait on a large eval set. The reserved cases get their own sessions once case 1 satisfies the rubric, and their outputs are checked against the founder's real past handling. Case locations, eval session IDs and per-case verdicts are noted in the build sheet. The launch-your-agent skill for Claude Managed Agents calls such 2–5 known-good cases a golden set and asks for them in Q2b.